Anthropic's Caylent case study describes why database migration was so costly for customers of Caylent, an AWS cloud consultancy. Moving from a legacy commercial database to a modern open-source one on AWS requires translating thousands of stored procedures one by one, at roughly four hours each. The engineers who can do it must be fluent in both platforms, and that expertise is rare. A single migration can cost more than 10,000 engineering hours before one workload is validated, so many Caylent customers deferred the move entirely and let technical debt compound.